**Recommended way to extend an scVI reference with new data?**

Use `load_query_data`. The scArches guide in the scvi-tools skill of Anthropic's bio-research plugin labels this Option A of its model surgery workflow and marks it as recommended. Model surgery means extending an existing reference model with new data, which the guide calls the query.

```python
scvi.model.SCVI.prepare_query_anndata(adata_query, reference_model)
extended_model = scvi.model.SCVI.load_query_data(adata_query, reference_model)
extended_model.train(max_epochs=200)
```

The first call aligns the query's data structure with the reference. The second creates a model initialized from the reference weights, and the third trains that extended model with `max_epochs=200`. The alternative, Option B, retrains on combined data and is suggested for large queries.